**Leaving while a long server job runs**

Suppose Claude started an export through a connector in a claude.ai chat or a Claude Code cloud session, and you need to step away. You can leave if the call became an MCP task, meaning the Model Context Protocol server runs it as a job. Claude normally picks up the outcome unprompted when the job succeeds or fails, even if inactivity stopped the session in the meantime. A missing result has a simple remedy: any message you send prompts Claude Code to check that MCP task once more.